**Decision guide: picking the advisor model for a given executor**

Two model choices go into any Claude API request that uses the advisor tool, a server-side tool in beta. The executor is the faster, lower-cost model, named in the request's top-level `model`. The advisor is the higher-intelligence model that supplies strategic guidance in the middle of generation, and it is named in the `model` field inside the tool definition. Work through these questions in order.

**1. Which model is the executor?** Settle this first, because it determines which advisors are allowed.

**2. Is the candidate advisor at least as capable as that executor?** The API enforces this rule and answers an invalid pairing with `400 invalid_request_error`. A `claude-sonnet-5` executor can consult `claude-opus-5-6` or `claude-opus-5-5`, among others. A `claude-opus-4-8` executor cannot consult `claude-opus-4-6`. Equal capability can satisfy the rule: `claude-opus-5-5` is a valid advisor for a `claude-opus-5-5` executor.

**3. Does the candidate require data retention?** Claude Opus 5.6 (`claude-opus-5-6`) is one advisor that does. When the organization doesn't meet that requirement, the request fails with the same `400 invalid_request_error`, even if the pairing itself is valid. Such an organization should name `claude-opus-5-5` as the advisor.

For a `claude-sonnet-5` executor in an organization that doesn't meet the Claude Opus 5.6 retention requirement, the relevant parts of the request look like this:

```json
{
  "model": "claude-sonnet-5",
  "tools": [
    {
      "type": "advisor_20260301",
      "name": "advisor",
      "model": "claude-opus-5-5"
    }
  ]
}
```

The outer `model` is the executor and the inner `model` is the advisor.